**If a tool isn't listed in a connector's `tool_policies`, it's blocked by default, right?**

It's the reverse: a tool without an entry is unrestricted. In the beta Claude Connectors API for Claude Enterprise, `tool_policies` sets the ceiling, meaning the most the owner lets members allow per tool. Each entry pairs a `tool_name` (or `*`, the connector-wide default) with a `max_permission`:

- `allow`: Claude calls the tool without asking;
- `ask`: the member approves every call;
- `blocked`: nobody can use the tool.

The `*` entry is listed first, then the others by `tool_name`, with each name appearing once.

```json
"tool_policies": [
  {"max_permission": "ask", "tool_name": "*"},
  {"max_permission": "blocked", "tool_name": "tool_name"}
]
```